A material weakness exists when one or more control deficiencies leave a reasonable possibility that a material misstatement of the financial statements will go unprevented or undetected on a timely basis. One strong indicator of it is the failure of broad, organization-level controls, especially tone at the top and oversight by the audit committee. That is the position of the `audit-support` skill, part of the finance plugin in Anthropic's `knowledge-work-plugins` repository, which names these controls entity-level controls in its SOX 404 guidance.